**Q: MCP Python SDK. How do I add a prompt?**

Write a function that returns the message people would otherwise type, give it one parameter for each part of the message that changes, and put `@mcp.prompt()` on the line directly above the function. A prompt is a saved message that your MCP server offers, which Claude Code and the Claude app list in a menu.

```python
@mcp.prompt()
def book_team_meeting(day: str) -> str:
    """Book the team meeting. Give the day as a date like 2027-03-01."""
    return f"Find an available room for eight people at 9:00 a.m. on {day}."
```

In this example the date is the only part that varies, so `day` is the single parameter. The decorator line is what turns `book_team_meeting` into a prompt.